Gareth, a site reliability engineer, runs a job that downloads text from Claude chats over a flaky connection. He wants a way to confirm that what he saved is identical to what the server holds.

The Claude Compliance API supplies a checksum for this. Its `ArtifactRetrieveResponse` object, the metadata of an artifact version, includes `md5`, a string holding the lowercase hex MD5 hash of the UTF-8 encoded artifact content. The hash matches the `content` field returned by the sibling `/content` endpoint.

```
GET /v1/compliance/apps/artifacts/{artifact_version_id}
GET /v1/compliance/apps/artifacts/{artifact_version_id}/content
```

Gareth reads `md5` from the first response and takes the `content` field from the second. He encodes that content as UTF-8, computes its MD5, writes the result in lowercase hexadecimal and compares the two strings.